**My manager asked which of our Agent Skills are being used and whether they still work as well as at launch. Where do I get that data?**

You'll have to collect it yourself. Usage analytics are not currently available through the Skills API, so implement application-level logging: have your own code record which Skills are included in each request. That log answers the first question in terms of which Skills your requests carry. For the second question, use two other inputs. Collect feedback from users, and rerun each Skill's evaluations periodically. Workflows and models evolve after launch, and repeated evaluations are how you detect drift or regressions in an Agent Skill that passed when it shipped.